The secretary of a neighborhood association would like the sound of each monthly Zoom meeting saved to disk, and a volunteer is building a Linux bot to do it. What code catches the sound?

The partner-built Zoom plugin in anthropics/knowledge-work-plugins answers this in its Meeting SDK Linux scenarios guide. A delegate class, which receives the audio through a callback, derives from `IZoomSDKAudioRawDataDelegate`. Its `onMixedAudioRawDataReceived` method gets an `AudioRawData*` and writes the buffer to a file, taking the bytes from `GetBuffer()` and the length from `GetBufferLen()`:

```cpp
class AudioRecorderDelegate : public IZoomSDKAudioRawDataDelegate {
    std::ofstream audioFile;

    void onMixedAudioRawDataReceived(AudioRawData* data) override {
        audioFile.write((char*)data->GetBuffer(), data->GetBufferLen());
    }
};

auto* audio_helper = GetAudioRawdataHelper();
audio_helper->subscribe(new AudioRecorderDelegate());
```

The last two lines register the class through the audio helper. They run after the bot has joined the meeting and started raw recording.